A product manager at a tutoring company is about to brief a contractor on adding live video lessons to the company's iPhone app, and she wants a simple outline of what happens between tapping "start lesson" and hanging up. The iOS Lifecycle Workflow page in the Video SDK skill of the partner-built Zoom plugin, part of Anthropic's knowledge-work-plugins repository on GitHub, gives her that outline. It breaks a Zoom Video SDK iOS app into seven stages: request token, SDK init, register delegates, join session, start/stop local media, render remote state from events, and leave and cleanup. The page draws them as a single top-down chain, so she can hand the contractor the diagram as written:

```mermaid
flowchart TD
  A[Request token] --> B[SDK init]
  B --> C[Register delegates]
  C --> D[Join session]
  D --> E[Start/stop local media]
  E --> F[Render remote state from events]
  F --> G[Leave and cleanup]
```